**I just installed the Zoom plugin for Claude and want to know what the RTMS data looks like. Is there a file that covers the formats?**

Yes. The partner-built Zoom plugin for Claude lives in the GitHub repository anthropics/knowledge-work-plugins, under `partner-built/zoom-plugin`. Its RTMS skill includes a reference file at `skills/rtms/references/media-types.md`, titled "RTMS - Media Types". That file documents the data formats for the five kinds of Zoom RTMS streams: audio, video, transcript, chat and screen share. It lists the bitmask values used to request each type, the numeric option codes for things like codec and resolution, example parameter objects, and JavaScript handlers for receiving the data. The plugin as a whole is meant for planning, building and debugging Zoom integrations.